An architecture firm has rolled out Claude Enterprise to designers, writers, and a few programmers. An internal tools developer must build a leadership dashboard showing how widely staff have taken it up. Her first plan, surveying every department, would measure opinions more than activity.

The Claude Enterprise Analytics API fits, because it reports organization-wide engagement, adoption, and cost data for Claude Enterprise organizations. It spans Claude products, including chat, projects, and Claude Code, so the designers' conversations and the programmers' coding sessions come from one API.

It uses an Analytics API key, created in claude.ai by the organization's primary owner with the `read:analytics` scope. The developer sends that key in the `x-api-key` header to endpoints under `https://api.anthropic.com/v1/organizations/analytics/`. Engagement and adoption data comes with all Enterprise plans, while the cost and usage endpoints reflect only usage credits on seat-based plans.